**Someone told me the Zip plugin for Claude has separate tools for things like departments, GL accounts and fields. Is that so?**

Yes, the tool list on the Zip plugin's Claude Marketplace page includes lookups for company settings and configuration in Zip, the procurement platform. Organizational and accounting data appear as `get_department`, `get_location`, `get_gl_account`, `get_category`, `get_expense_category`, `get_currency` and `get_item_account`. Permission groups have `get_permission_group`. For fields and their options, the list shows `get_field` and `get_options_for_field`, next to `get_lookup` and `get_lookup_option`. There is also `get_context_library`. The listing describes the matching capability as browsing departments, locations, GL accounts, categories and other company settings.